# Design note: why the MCP tunnel CA check goes beyond printed fingerprints

In a Claude Enterprise MCP tunnel leak response, the Owner judges the tunnel page's **Certificates** against a list of expected certificate authorities (CAs) that the engineer prepares. The list is built in layers.

**Printed fingerprints.** The engineer prints the CA fingerprint for each install of the tunnel, stopped or running, including installs that share a cluster or host. Helm installs need their own name and cluster context, and Docker Compose installs their own deployment directory. An added host has the same CA as its first host.

**Recorded fingerprints.** A proxy can use an old CA that the command doesn't print. The old fingerprint is copied from your records in two cases:

- A replacement failed or is incomplete, or a CA was lost, and some proxy (added hosts included) might still serve the old server certificate.
- An install that has ever connected prints nothing, or a fingerprint that the Owner can't find under **Certificates**.

The reverse also holds. After a return to the old CA, list the new CA's fingerprint if any proxy, added hosts included, might still serve a certificate from it.

**Missing records.** An old or new CA explains one certificate only if one of the cases above applies, a running proxy might still serve it, and its fingerprint was not recorded. With all three true, the Owner leaves every certificate unrevoked, contacts the Anthropic account team, and still checks tokens.

**The comparison.** A certificate or token that no cluster or host uses and no Owner recognizes is unknown. The Owner revokes it unless the missing-records exception prevents that, and the compromised MCP tunnel response follows in both outcomes.